**Decision guide: which Claude Enterprise endpoint answers your spending question**

Spend controls live in the Claude Enterprise Admin API, a public beta for Enterprise plans with usage credits enabled. Match your need to one of these cases.

*You want to know what limit applies to each member and how close they are to it.* Use the spend limits resource. `GET /v1/organizations/spend_limits/effective` covers all members, and `GET /v1/organizations/spend_limits/{spend_limit_id}` addresses one limit by its ID.

*One person needs a different cap from their peers.* Call `POST /v1/organizations/spend_limits` to create a per-user override, a limit that pins the member regardless of what they would inherit. When the exception should end, `DELETE /v1/organizations/spend_limits/{spend_limit_id}` clears it and the member falls back to the inherited limit.

*Members are asking for more, and you need to respond.* Use the spend limit increase requests resource. List the queue with `GET /v1/organizations/spend_limit_increase_requests`, open one with `GET /v1/organizations/spend_limit_increase_requests/{id}`, then decide with `POST /v1/organizations/spend_limit_increase_requests/{id}/approve` or `POST /v1/organizations/spend_limit_increase_requests/{id}/deny`. A `pending` request, one that is waiting on an admin, normally includes a live `spend_summary` showing the member's effective limit and period-to-date spend, though that field can be null when it couldn't be computed. Writing a limit directly leaves a pending request pending, so use the approve endpoint to resolve it.

*You want to file a request on someone's behalf.* The API cannot do that. A request comes into being only when the member clicks "request more usage" in claude.ai.

*You need usage and cost reports per user or bucketed by time.* Choose the Analytics API, since the spend limit endpoints are not the reporting tool.

*Finance wants spend tracked by cost code.* Set project tags, a beta feature, with the Admin API.